**Q: Before I write a parser: what are the top-level keys in the JSON when a Claude Tag Slack channel lookup succeeds?**

The example 200 response for the Claude API's beta Get Slack Channel endpoint (`GET /v1/organizations/claude_tag/slack_channels/{id}`) shows seven top-level fields:

- `id`
- `created_at`
- `updated_at`
- `settings`
- `slack`
- `sources`
- `type`

In that example, `type` is `"slack_channel"`, and the two timestamps look like `"2019-12-27T18:11:19.117Z"`. Three of the fields are nested objects. `settings` holds the channel's settings, `sources` names the settings level each value comes from, and `slack` contains `channel_id` and `workspace_id`.